**`sk-ant-oat01-`: the prefix of a federated access token**

`sk-ant-oat01-` is how the `access_token` begins when a Workload Identity Federation (WIF) exchange succeeds. WIF is the Claude Platform feature that trades a workload's identity token, such as a Kubernetes pod's projected service account token, for an Anthropic access token. The same successful response includes `expires_in`, whose value is expressed in seconds. Checking for both fields is the way to verify a new Kubernetes federation setup.